**Q: So I need to tab through a long form, maybe twenty fields deep, using the Messages API browser tools. Is there some way to say "press this twenty times," and is there a ceiling?**

Set `repeat` on the browser toolset's `key` action. In the Claude Messages API, that action takes a `BrowserKeyInput` object with three fields. `text` is a string with the key, chord or space-separated sequence to press. `repeat` is optional and gives the number of times to repeat; it defaults to 1 and accepts values from 1 to 100. `tab_id`, also optional, chooses the browser tab. Twenty presses of Tab fit well under the ceiling of 100:

```json
{
  "text": "Tab",
  "repeat": 20
}
```